cash-flow-snapshot, from Anthropic's Small Business plugin, tells Claude always to establish the starting cash balance and never to assume one. Claude either pulls it from connected data or asks: "What's in the business account right now, and as of what date?" The skill's reason is that "will I make payroll" is a question about the balance, not the net. When nobody knows the figure, the output is headed "no opening balance — net change only" and cash-on-hand is dropped from the risk flags.